**Is the thread ID enough to open a thread stream on Bedrock?**

*I have a thread ID. Can I stream its events with that alone, or does the Bedrock Managed Agents API want more?*

You need two IDs. Stream Session Thread Events, part of the Claude API's Managed Agents beta on Amazon Bedrock, has two path parameters, and both are strings. `session_id` is the unique identifier of the session that the thread belongs to. `thread_id` is the ID of the thread whose events you want to stream. The session comes first in the URL:

```
GET /anthropic/v1/sessions/{session_id}/threads/{thread_id}/stream
```

Keep the session ID next to the thread ID in your application so that you can build this path.